**Design note: preparing a team to pause agents on self-hosted Claude Managed Agents**

Organizations obtain self-hosted Claude Managed Agents by contacting their Anthropic account team. Once a server is running, the team should know how to pause an agent, meaning interrupt its sessions and refuse new work, and how to verify the result.

*Credentials.* Where single sign-on is set up, an administrator or the agent's creator gets a token from the terminal login command by adding `-print-env`. The command takes the server's `https://` address or a port forward to `127.0.0.1`. The operator's terminal points at the server, has `ANTHROPIC_API_KEY` unset, and has the token in `ANTHROPIC_AUTH_TOKEN`.

*Console option.* A server whose console shows risk detection allows pausing without a terminal, for agents that aren't archived or already paused. The operator opens the agent under **Agents**, compares the ID in the URL, clicks **Pause agent** and confirms. Sessions may still read **Idle** there while the agent is labeled **Pausing…** or **Paused**.

*Verification.* A Python SDK check, rerun until `status.type` is `paused`, reports the agent's state. An administrator should run it, because no one else sees all of the sessions:

```python
client = Anthropic()

agent = client.beta.agents.retrieve("agent_local_011CYm1BLqPXpQRk5khsSXrs")
print(agent.to_dict().get("status"))

for session in client.beta.sessions.list(agent_id=agent.id, include_archived=True):
    print(session.id, session.environment_id, session.status)
```

*Client handling.* Applications should recognize a `400` with `error.details.error_code` equal to `agent_paused`. It arrives for new sessions, messages, tool confirmations, and new sessions of coordinators that list the agent as a subagent. Tool results still go through unless an interrupt accompanies them in the request.